**Q: I assumed I could run my group-provisioning script twice and the Claude API would reject the second "Engineering" group as a duplicate name. Is that right?**

That assumption is wrong. In a Claude Enterprise organization, the `name` of an RBAC Group is not uniqueness-enforced. Calling `POST /v1/organizations/rbac_groups` with a name that an existing group already has will not be refused on the grounds that the name is taken.

So you can't rely on a duplicate-name error to make your script safe to rerun. To tell groups apart, use the `id` field of the `RBACGroup` object rather than its name. The `name` still has to be a string of 1 to 255 characters, and the RBAC Groups API is available only to Claude Enterprise organizations.